The Python backend of a coworking-space app reports problems inconsistently: a dictionary with an error key here, `None` there. Its developer wants one path for everything that goes wrong when Claude requests a tool.

In a hand-written Claude API agentic loop, let the dispatcher (the function mapping tool names to code) raise. Failed validation and an unrecognized name both work as exceptions:

```python
def run_tool(name, tool_input):
    if name == "create_calendar_event":
        if "attendees" in tool_input and len(tool_input["attendees"]) > 10:
            raise ValueError("Too many attendees (max 10)")
        return {"event_id": "evt_123", "status": "created", "title": tool_input["title"]}
    raise ValueError(f"Unknown tool: {name}")
```

The loop calls `run_tool` inside a `try`, and its `except` branch converts either exception into a flagged result for `block`, the `tool_use` request being answered:

```python
except Exception as exc:
    tool_results.append({
        "type": "tool_result",
        "tool_use_id": block.id,
        "content": str(exc),
        "is_error": True,
    })
```

Claude then receives the flag along with the exception's message.